**Kickoff checklist for a team building a legal summarizer on the Claude API**

Settle these points before anyone writes production code.

- [ ] **Pick the PDF library for your stack.** Text has to be extracted before it is summarized. Anthropic's examples use `pypdf` for Python, `pdf-parse` for TypeScript, `pdf-reader` for Ruby, `smalot/pdfparser` for PHP, `PdfPig` for C#, `org.apache.pdfbox:pdfbox` for Java, `pdf-extract` for Rust and `github.com/ledongthuc/pdf` for Go.

- [ ] **Choose the first model.** Accuracy comes first in legal work, so the starting point is Claude Opus 5.6. Record the condition for changing it: when document size or volume turns cost into a concern, try a smaller model such as Claude Haiku 5.5.

- [ ] **Agree on the function's inputs.** Anthropic's Python example accepts the document text and a list of details to extract, and sets two defaults:

```python
def summarize_document(
    text, details_to_extract, model="claude-opus-5-6", max_tokens=16000
):
```

- [ ] **Agree on how to read the reply.** The same function looks through `response.content`, the list of blocks returned by `client.messages.create()`, and takes the first one whose `type` is `"text"`:

```python
return next(block.text for block in response.content if block.type == "text")
```

- [ ] **Describe the style your readers want.** Style is controlled by changing the prompt. Decide how wordy the summary should be, how much technical terminology it may use, and whether it gives a higher-level or lower-level account of the document. A summary for a leasing agent and one for an attorney may call for different prompt wording on all three.